Workflows that have a Claude Code OAuth token can authenticate with it in place of an Anthropic API key. The token goes in the `claude_code_oauth_token` input, whereas a key for direct Anthropic API authentication goes in `anthropic_api_key`. Both are static credential inputs of the Claude Code Base Action for GitHub Actions.

```yaml
- name: Run Claude Code with OAuth token
  uses: anthropics/claude-code-base-action@beta
  with:
    prompt: "Update dependencies"
    claude_args: '--allowedTools "Bash(git:*),Read,Glob,Grep"'
    claude_code_oauth_token: ${{ secrets.CLAUDE_CODE_OAUTH_TOKEN }}
```